Claude Haiku 5.5's reading list for replayed `thinking` blocks consists of Claude Sonnet 5, Claude Opus 4.8, Claude Haiku 4.5 and earlier models. Claude Opus 5, Claude Opus 5.5, Claude Sonnet 5.5 and all Claude Fable and Claude Mythos models are off the list. Switching a conversation from one of those onto Claude Haiku 5.5 counts as a downgrade: the Claude API drops the unreadable blocks with reason `model_binding_mismatch` and returns 200, whether `prefix_mismatch_behavior` is `"error"` or `"drop_block"`.